`/reload-plugins` is the Claude Code command that loads a mod into a session that was already open when the mod was installed or updated from the shell. A mod is a plugin of JavaScript or TypeScript event handlers that changes how Claude Code looks and behaves. Run the command in the open session itself:

```
/reload-plugins
```